**Claude Code cannot find a program it tried to run**

A program that isn't installed, or whose folder is missing from your `PATH`, is one that Claude Code cannot locate. To recover, install it if it is absent, or put its directory on `PATH` if it already exists on the machine. Then relaunch Claude Code from a shell where that program resolves. The error for this situation is a pair of messages: `Command failed with ENOENT: <command>`, accompanied by `Executable not found in $PATH`.